Olivia has just taken over as administrator at a small robotics firm. She sees an entry named `ci-deploy-bot` among the organization's identities and looks for the place on that entry that says what the bot is authorized to do.

That entry is a service account in the Claude API: a named non-human identity within the caller's organization. It is a pure identity, consisting of a name plus an organization. Authorization lives on whatever references the account, namely federation rules, so those rules are where Olivia should look.

The Update Service Account endpoint, `POST /v1/organizations/service_accounts/{service_account_id}`, edits only the account's `description` and its org-level `organization_role` (`"admin"` or `"developer"`). Calling it requires an OAuth access token with the `org:admin` scope.